A freelance developer named Tomás is building a tool for a language school. A teacher drops in one recorded lesson and waits on the page for the text to appear.

For this case, the `scribe` skill in the partner-built Zoom plugin for Claude recommends Zoom Scribe's fast mode, which it assigns to situations where a user uploads one file and expects a transcript immediately. The flow has four steps. First, the browser uploads the file to the developer's backend. The backend then generates a Build JWT and calls the transcription endpoint:

```
POST /aiservices/scribe/transcribe
```

Finally, the backend returns the transcript JSON to the caller. In Tomás's tool, the teacher's browser talks only to his own server, while that server produces the Build JWT and makes the call to Zoom Scribe.